Starting from scratch, Noor is building a small automation client and has decided never to implement the old handshake. To keep startup simple, she plans to skip any opening check and send real requests straight to whichever server she launches.

The Model Context Protocol (MCP) stdio transport, specification 2026-07-28, allows that. A client that supports only modern versions, which use per-request metadata, does not need to probe with `server/discover`. Probing is still RECOMMENDED, though. Noor's users might point her client at a legacy server, one built around the `initialize` handshake. Some of those servers do not validate that a request arrives after `initialize`, and would process a method such as `tools/call` under legacy semantics. Sending `server/discover` first, with her preferred modern version in `_meta`, yields a deterministic failure against such a server, which her client can report to the user.